`JsonOutputFormat` carries a raw JSON schema in the Claude C# SDK. Its `Schema` property takes a `Dictionary<string, JsonElement>`, and each key (`type`, `properties`, `required`, `additionalProperties`) receives a value made by `JsonSerializer.SerializeToElement(...)`. The object is assigned to `OutputConfig.Format` within the `MessageCreateParams` passed to `client.Messages.Create`. This requests structured outputs, meaning Claude's response follows the schema.

```csharp
var response = await client.Messages.Create(new MessageCreateParams
{
    Model = Model.ClaudeOpus5_6,
    MaxTokens = 1024,
    Messages = [new UserMessageParam { Content = "Extract the name: John Smith (john@example.com)" }],
    OutputConfig = new OutputConfig
    {
        Format = new JsonOutputFormat
        {
            Schema = new Dictionary<string, JsonElement>
            {
                ["type"] = JsonSerializer.SerializeToElement("object"),
                ["properties"] = JsonSerializer.SerializeToElement(new { name = new { type = "string" } }),
                ["required"] = JsonSerializer.SerializeToElement(new[] { "name" }),
                ["additionalProperties"] = JsonSerializer.SerializeToElement(false),
            },
        },
    },
});
```